# Timeline of a Zoom Video SDK session in Flutter

The Video SDK Flutter preflight runbook, part of the partner-built Zoom plugin in `anthropics/knowledge-work-plugins`, spreads its checks across the life of a session. Laid out in time, they run as follows.

**Before anything starts.** The Video SDK app's SDK Key and Secret are held on the server side.

**Stage 1, initialization.** The app initializes the SDK client/context and registers its event listeners.

**Stage 2, token.** The session token is generated or fetched from the backend. The runbook specifies a backend-generated session JWT token.

**Just before the join.** By this point `sessionName`, `userName` and the role type have to be resolved.

**Stage 3, join.** The app joins the session and establishes its media streams.

**Stage 4, active session.** Participant, media and control events arrive and the app handles them. The runbook sets three rules for event and state handling. Participant state stays keyed by user/session IDs. Subscribe and unsubscribe transitions are reconciled for video, audio and share streams. Reconnect events and device-change events count as first-class state transitions.

**Exit.** Cleanup means leaving or ending the session and releasing helper and client resources. Listeners are removed as well, and the runbook gives the reason: to avoid duplicate callbacks on rejoin.

**Ahead of the next deployment update.** One check falls outside any single session. The runbook says to re-check SDK version compatibility before deployment updates.